Windows-style paths, the kind written with backslashes, should not appear anywhere in an Agent Skill, a directory of instructions and scripts that Claude navigates like a filesystem. The checklist item that Anthropic gives for this reads "No Windows-style paths (all forward slashes)," and it is to be verified before the Skill is shared. A pointer to a reference file is written `reference/guide.md`, never `reference\guide.md`.